**Two Illustrations Side by Side: Risk Assessment and API Documentation**

Anthropic's guide "Building Effective AI Agents" uses hypothetical scenarios to show how multi-agent workflows differ in shape. Two of them make a useful contrast.

The first is a parallel workflow, in which agents work simultaneously. A financial institution evaluates loan applications and investment proposals. After a data aggregation agent gathers the information, agents for credit risk, market risk, operational risk and regulatory compliance analyze it at the same time with their own tools. A risk aggregation and decision engine then weights their assessments according to institutional policies, and decision makers receive risk scores and approval/denial recommendations.

The second is an evaluator-optimizer workflow, in which work loops between two roles. A generator agent drafts API documentation from a codebase, with endpoint descriptions, parameters, examples and authentication requirements. A technical evaluator agent compares the draft with the actual code for parameter types, endpoint coverage and example correctness. Revision continues until all criteria are met, which the guide says typically takes 2-4 cycles.

Dependence between agents separates the two designs. In the documentation case, each revision rests on the evaluator's actionable guidance, measured against predefined criteria, and the generator incorporates it in successive improvements. The guide likens this to writer-editor collaboration. Such dependence is a reason it gives for avoiding parallel workflows, which it advises against when agents need to build on each other's work or need cumulative context in a specific sequence. It gives the same advice when a task requires a specific order of operations or deterministic results from a defined sequence, and when resource constraints like model quotas make parallel processing inefficient.